Saving a new item to a team's knowledge graph while staying inside Claude is possible through Tana, which is listed in the Claude marketplace. After Tana is connected, new items can be written back from Claude to the graph that the team keeps in Tana. By Tana's own account, the content remains connected and searchable, and it is ready for whichever conversation comes next, whether that conversation is human or AI.